**Q: I'm writing my first MessageDisplay hook for Claude Code. What does my script get handed?**

A MessageDisplay hook runs while an assistant message streams to the screen, and a command hook reads its JSON input from stdin. Besides the common input fields, Claude Code sends five fields for this event: `turn_id` (the UUID of the current turn), `message_id` (the UUID of the assistant message being displayed), `index` (this batch's position in the message), `final` (whether this is the last batch), and `delta` (the new text).

```json
{
  "session_id": "abc123",
  "transcript_path": "/Users/.../.claude/projects/.../transcript.jsonl",
  "cwd": "/Users/my-project",
  "hook_event_name": "MessageDisplay",
  "turn_id": "0c9e6a2f-7d41-4f4e-9a15-3f4f7c2b8d10",
  "message_id": "5b2a9c8e-1f63-4d8a-b7c4-9e0d2a6f1c3b",
  "index": 0,
  "final": false,
  "delta": "Here is the plan:\n"
}
```